A coordinator and several subagents working in one Claude Managed Agents session produce multiple threads, and a browser can show all of them. The viewer is the Console's own, but it runs from a local server that the `ant` CLI binds to `127.0.0.1`. No credential reaches the page: API calls are made by the local `ant` process, which is the only thing the page communicates with. To get this view in place of the terminal one, run `ant beta:sessions connect <session-id> --web`.